A summary of changes, file-level inline comments and tracking of the user's daily usage quota come with each review from this Claude Code plugin. Its listing describes the feedback as line-specific, accompanied by file paths, and paired with actionable suggestions for fixes. The plugin that returns its results in this form is Optibot Code Review, found in the Claude marketplace.